# How to handle a 429 from the Zoom REST API

These steps follow the REST API common-errors reference in the partner-built Zoom plugin for Claude, part of Anthropic's knowledge-work-plugins repository.

**Step 1: Recognize the response.** A 429 Too Many Requests response appears in the reference with this body:

```json
{
  "code": 200,
  "message": "You have reached the maximum per-second rate limit for this API."
}
```

Here `200` is Zoom's own error code inside the body, while the HTTP status is 429. The recommended solution is exponential backoff, in which the wait grows with each retry.

**Step 2: Wrap the call in a retry loop.** The example `apiCallWithBackoff` makes up to three attempts by default. After a 429 it waits for the number of seconds given in the `Retry-After` header. Without that header, it waits `Math.pow(2, attempt)` seconds. Once the attempts are used up, it throws "Max retries exceeded".

```javascript
async function apiCallWithBackoff(url, options, maxRetries = 3) {
  for (let attempt = 1; attempt <= maxRetries; attempt++) {
    const response = await fetch(url, options);

    if (response.status === 429) {
      const retryAfter = response.headers.get('Retry-After') || Math.pow(2, attempt);
      console.log(`Rate limited. Retrying after ${retryAfter}s`);
      await sleep(retryAfter * 1000);
      continue;
    }

    return response;
  }

  throw new Error('Max retries exceeded');
}

function sleep(ms) {
  return new Promise(resolve => setTimeout(resolve, ms));
}
```

**Step 3: Check the rate-limit status.** Two response headers, `X-RateLimit-Remaining` and `X-RateLimit-Type`, report it:

```javascript
const remaining = response.headers.get('X-RateLimit-Remaining');
const type = response.headers.get('X-RateLimit-Type');

console.log(`Rate limit remaining: ${remaining} (${type})`);
```